Accuracy, bias, volume contribution and `trust_zone` are stored values in TrueGradient that can be combined to show where forecast risk is greatest. The resulting ranking can be drawn up for products, SKUs, variants, categories, brands, channels or regions. Within the TrueGradient Planning Analysis plugin for Claude, the skill that produces it is `truegradient-forecast-risk`.